`com.anthropic.models.beta.AnthropicBeta` is the class that represents beta headers in the Anthropic Java SDK. A beta header enables a Claude API beta feature, meaning functionality made available ahead of general release so that early feedback can be collected and the new behavior tested. Values of this class are passed to `.addBeta()` on the message parameters builder.

```java
import com.anthropic.models.beta.AnthropicBeta;

AnthropicBeta beta = AnthropicBeta.CONTEXT_MANAGEMENT_2025_06_27;
```

This constant is the header for context editing.